**`accumulate_managed_agents_event` (Python SDK)**

`accumulate_managed_agents_event(snapshot, event)` is the Python accumulator helper for event deltas, the live text previews in Claude Managed Agents (beta). It folds an `event_start` or `event_delta` into a snapshot shaped as an `agent.message`. When the buffered `agent.message` arrives, which is the complete event emitted after the model request finishes, it replaces the snapshot. The helper does not store snapshots by event, so the developer holds them in a map keyed by event ID:

```python
previews: dict[str, BetaManagedAgentsAgentMessageEvent] = {}
```